Rather than trusting a standard schema, Claude is told to test a supported connector and describe what comes back for the plant's specific account; an ERP also gets its record types checked and questions on scope, revision, cost fields and work orders from `reference/erp-scope.md`. When the connector isn't live, the only permitted instructions are its row in the setup-steps table of `known-systems.md`, quoted exactly. Invented steps such as "sign in and authorise" are ruled out. These rules govern Step 1 of the `onboarding` skill in Claude for Manufacturing.